**One-time Windows permission in the Claude Science desktop app**

The one-time Windows permission in the Claude Science desktop app lets cells run git and Command Prompt scripts and lets PowerShell change folders. If the app asks, **Yes** has Windows request approval, which means an administrator's password for someone who isn't an administrator. **No** leaves those features off. Python and R cells work with either answer. The **Ask Windows now** button under **Settings** > **Permissions** grants the permission later. The standalone app has closed, and access ended on December 16, 2026 (January 8, 2027 for Enterprise).